After launch, Claude may be present in only some of the Slack channels chosen on the **Launch Claude Tag** step. Claude Tag itself is turned on in this situation, and what remains is channel membership. Go to every selected channel that lacks Claude and run `/invite @Claude` there. Setup reports the partial join with the message "Couldn't add Claude to some channels. Add Claude from Slack instead."